**I'm new to writing MCP clients and want to add sampling. Do I really have to build the part that gathers context from servers? It looks like the hardest bit.**

Under the Model Context Protocol proposal SEP-1577 (created 2025-09-30), you don't. It soft-deprecated the `includeContext` values `"thisServer"` and `"allServers"` on `sampling/createMessage` and put them behind a capability, which made context support explicitly optional for clients. The aim was to cut the complexity of client implementations and to encourage context-free sampling, meaning sampling that works without context inclusion. A client that does support context signals it with the `sampling.context` capability, and yours can leave that out. SEP-1577 shows the design as accepted, so consult the current MCP specification for what is required today.